Pasting text into a prompt became a third less likely among developers over six months, while connecting a tool server or using a skill became about twice as likely. Both findings describe developer behavior in Claude Code, measured in aggregate by Anthropic for the period from March to September 2026 and presented alongside its explanation of why Claude Opus 5.5 suits context-heavy sessions.